**From a prompt to a launched site**

Launching an entire website from a prompt, along with designing its pages, handling its CMS content, adding motion and analyzing its traffic, is the range of work that the Claude marketplace lists for one website-building plugin. All of it happens within the permissions already set in the user's workspace. That plugin is Webflow, which connects Claude to the Webflow visual website platform. CMS here stands for content management system.